**Vector database**

A vector database is a specialized database optimized for storing, comparing and searching through long lists of numbers such as embeddings, which are numerical representations of text. In the retrieval-augmented generation (RAG) pipeline from Claude Academy's "Building with the Claude API" course, it holds the embeddings of a document's text chunks. Filling it is step 3 of the pipeline. Later it receives the embedding of a user's query and returns the closest match, which is used in the prompt sent to Claude.